Two inference geographies, global and U.S., and availability in most AWS commercial regions make up the coverage Anthropic described on May 11, 2026. The company phrased both in the future tense, saying the service would be available in those regions and would support those geographies. The service in question, announced as generally available that day, was the Claude Platform on AWS.